**Where do the system prompt and tool list go if I want my Claude Managed Agents setup in git?**

They go in plain files that you sync with the `ant` CLI. In Claude Managed Agents, Anthropic's hosted agent service, both the agent (the reusable config of model, tools and prompt) and the environment (the sandbox its tools run in) are version-controlled definitions. An agent lives in `agents/<name>.md`: the YAML frontmatter carries `name`, `model`, `tools`, `mcp_servers` and `skills`, and the Markdown body below it is the system prompt. An environment lives in `environments/<name>.yaml`. Syncing them is a setup step, separate from the code that runs on each invocation:

```sh
ant apply agents/<name>.md environments/<name>.yaml
```